**Q: Drafting a checklist for upgrading our app to newer Claude models. Does the code execution tool deserve a line on it?**

Yes. Older versions of the Claude API's code execution tool aren't guaranteed to stay compatible with newer models, so the tool type in your request should be reviewed whenever the model changes.

Put two items on the list. First, check the tool versions and the API support for the model you're adopting. Second, prefer the newest tool version your integration supports. The current versions, oldest to newest, are `code_execution_20250825`, `code_execution_20260120` and `code_execution_20260521`, and each builds on the one before it. Every supported model accepts all three. You can also confirm that the new model accepts the tool by reading `capabilities.server_tools.code_execution.supported` from the Models API.